The code execution tool is an Anthropic API feature, announced in public beta on May 22, 2025 for use with Claude Opus 4 and Sonnet 4, that lets Claude run Python code in a sandboxed environment. The code produces computational results and data visualizations. Anthropic describes the tool as turning Claude "from a code-writing assistant into a data analyst" that can iterate on visualizations, clean datasets and derive insights directly within API calls.